# True or false: six claims about workload authorization grants

These claims concern workload authorization grants (beta) in self-hosted Claude Managed Agents, where a `wag` vault credential lets the server get an OAuth token for an agent.

**"The OAuth credential validation endpoint verifies a `wag` credential."** False. It can't test one and returns a `400` error.

**"A real session is the first test."** True. Start one with only the grant's vault, ask for an MCP tool, and confirm the call if it waits. An `agent.mcp_tool_result` event must hold the tool's answer. Repeated with no vault, a `session.error` event must show `no credential is stored` for the MCP server's entry.

**"Archiving removes the secret that the grant replaced."** False. Archiving can leave a secret stored. Once nothing uses the earlier secret, revoke it where it was issued and delete its credential.

**"Deleting the `wag` credential stops the agent."** False. If the credential or its vault is deleted or archived, running sessions call the MCP server with another credential or none. Leave both in place when stopping access.

**"Revocation may not take effect at once."** True. A revoked token can work until it expires. Servers also reuse a session's token until it nears expiry, for an hour at most, so the session can miss authorization server changes until then.

**"After a signing key leak, revoking tokens is enough."** False. Right away, follow each leak rule for the agent identity issuer setup, treating authorization servers as receivers. Also have each authorization server revoke the agents' tokens, which can still work until expiry.